**One request, one text document and one PDF. When the citations come back, how does my code tell which position fields to read?**

Branch on each citation's `type`. In Claude API responses, `char_location` marks a citation from a plain text document and `page_location` marks one from a PDF.

```json
{
  "type": "char_location",
  "cited_text": "The exact text being cited",
  "document_index": 0,
  "document_title": "Document Title",
  "start_char_index": 0,
  "end_char_index": 50
}
```

For `char_location`, read `start_char_index`, which is 0-indexed, and `end_char_index`, which is exclusive, so this example covers characters 0 through 49. For `page_location`, read `start_page_number` and `end_page_number`. The start page is 1-indexed and the end page is exclusive, so values of 1 and 2 refer to page 1 alone.